**Questions and answers about Genius Council**

*Who makes it, and where is it listed?*
Lex from SigmaStudioz is the author. Genius Council appears as a plugin in the Claude marketplace on claude.com.

*What is it for?*
It is built for real decisions. The user's decision goes before ten named problem-solving habits, which act as the members of a council, and what comes back is one call.

*What does the plugin include?*
One skill is included, and its name is `genius-council`. The skill's job is to weigh the decision through the ten named habits at once.

*Do the members have to agree?*
The listing describes disagreement as part of the answer. It says that "one member argues the other side," so an opposing case is included by design. It also says that "the disagreements come with what would settle them," which means a split among members is presented together with what would resolve it.

*If the members disagree, is the user left with several options?*
According to the listing, no. Although the answer includes an opposing argument and the members' disagreements, it still closes on a single recommendation.

*What exactly comes at the end?*
In the listing's words, "the answer ends with one recommendation, its first step and a tripwire." Those three closing items are the recommendation itself, the step that starts it, and the tripwire.